Signups that never activate, revenue that isn't retained, and early enthusiasm that doesn't turn into repeat usage can each flatter a startup's numbers. Founders are advised to spell out which such patterns apply to their own product, then, when real data comes in, have Claude argue the skeptic's side against their traction. In Anthropic's "The Founder's Playbook: Building an AI-Native Startup," these misleading patterns are called false positives for product-market fit.